**Our AWS admins aren't named anywhere in the EFS bucket setup, so they can't see or break anything in it. Correct?**

That's mistaken. Anyone in the AWS account who can create IAM roles, or who has wide S3 and KMS rights, can read the transcripts, review files and file metadata in an Enterprise Frontier Safeguards (EFS) bucket. They can also delete files and cut off Anthropic's access. Weigh that before you share the account.

For a record of deletes, turn on CloudTrail data events for the bucket. Each delete that a role makes is then recorded in an event naming the role and its source identity. Lifecycle expiry does not appear in those events, so objects that age out leave no entry there.